**Who can use the workspace spending emails?**

*A friend at another company gets an email when their Claude Platform workspace passes a certain spend. I'd love that for ours. Does every account have it?*

It depends on how you are billed. These alerts are offered to organizations that Anthropic bills directly. If yours is one, you choose the amount, and an email goes out when the workspace's spending reaches it.

To set one up, visit the Spend limits page in the Claude Console (`platform.claude.com/spending/spend-limits`) and select the workspace from the dropdown under **Workspace limits**. Next to **Email notifications**, click **Add notification** or **Edit**. The workspace's **Monthly spend limit**, which caps spending rather than announcing it, is configured on that same page.